**Where an MCP tool's logic runs**

Schemas and descriptions state what a Model Context Protocol (MCP) tool accepts and returns, while a separate piece of code does the work, such as fetching weather data. With the TypeScript MCP SDK (2.0.0 or higher), the example weather server places that work in an async function, the last argument to `server.registerTool()`:

```typescript
server.registerTool(
  "get_forecast",
  { /* title, annotations, description, inputSchema, outputSchema */ },
  async ({ latitude, longitude }) => {
    // request the forecast and return it
  },
);
```

That function is called the tool execution handler.